**Fewer approval prompts in Claude Desktop tasks, including Claude in Chrome**

Mei, an operations analyst, complained that her long tasks in Claude Desktop kept stopping to ask for permission, including during the steps that ran in Chrome.

Her administrator can allow "Skip all approvals" mode with the boolean key `skipApprovalsEnabled`, added in Claude Desktop v20.3155.1 (2026-12-24). That is the MDM key name, and the JSON form for local-file or bootstrap configuration is:

```json
{
  "workspace": {
    "skipApprovalsEnabled": true
  }
}
```

Version 20.10192.0 (2026-12-29) extended the setting so that, in tasks, it also covers Claude in Chrome. One kind of prompt remains there: Claude still asks about websites unless `autoModeEnabled` is `true` and the model supports Auto mode. If Mei keeps seeing website questions, her administrator checks those two conditions.